The `include_archived` option controls whether archived records appear when you list vaults or vault credentials in Claude Managed Agents (beta). Without it, the listing excludes them. Pass the following to include them:

```
include_archived=true
```

It works for both kinds of list: vaults, which group an end user's credentials, and the credentials themselves. Hard-deleted records are not retained, so the option cannot bring those back.